**Q: Two symptoms on our Zoom Meeting SDK page. Sometimes the join dies almost immediately, and separately the thing only loads some of the time. Likely causes?**

The fast decision tree in the Meeting SDK preflight runbook, part of the partner-built Zoom plugin in Anthropic's knowledge-work-plugins repository, treats these as different problems.

A join that fails quickly is attributed to a signature payload mismatch or an expired signature. For the mismatch, the runbook's advice is to confirm that `meetingNumber` and `role` in the signature match the join request.

Intermittent load issues are attributed to cross-origin isolation (the COOP/COEP setup) or to interference from a browser extension.